**Library or standard library for signature checks?**

Developers building an AI security server, the verdict service for Claude Enterprise's Inference hooks, can pick a Standard Webhooks verification library, offered for most languages, or add no dependency where the language ships HMAC. Python does. From the decoded secret (`key`), the `webhook-id` and `webhook-timestamp` values and the raw `body`, it builds the expected signature:

```python
expected = b"v1," + base64.b64encode(hmac.new(key, f"{message_id}.{timestamp}.".encode() + body, hashlib.sha256).digest())
```

Each item of `signatures.split()`, taken from `webhook-signature`, is then encoded to bytes and tested. Strings with non-ASCII characters would raise an error in the comparison function, `hmac.compare_digest`.